**I tried adding a plugin marketplace in claude.ai and was told it isn't on an approved list. What does that mean, and would my admin see the same thing?**

Your Team or Enterprise organization has restricted which Git repositories can be used as marketplaces, and Claude refused yours. A member adding one from their plugins page sees one of two messages:

* "This marketplace isn't on your organization's approved list. Contact your administrator to get it approved."
* "Your organization has blocked this marketplace. Contact your administrator."

A manager gets more detail. When a refusal happens during **Sync from GitHub** or **Sync from GitLab** in **Organization settings**, the message names the repository and the list that refused it. An Owner controls those lists, `strictKnownMarketplaces` and `blockedMarketplaces`.